An organization that wants its stored Claude chats, projects, and files encrypted with a key in its own cloud account, rather than with a key Anthropic manages, has an option on the Enterprise account type. Eligible Claude Enterprise organizations can hold the key themselves and have it applied to certain new Claude data at rest. Anthropic calls this capability customer-managed encryption keys, abbreviated CMEK.